# Who does what in an Inference hooks rollout: questions from a project kickoff

*Our Claude Enterprise organization wants Inference hooks. Is this a settings change or a software project?*

It is both. Inference hooks send chosen content to an AI security server and wait for an allow or deny verdict before Claude processes it. Someone configures the feature in claude.ai, and a server has to exist at an HTTPS endpoint to answer.

*What does the engineering team deliver?*

The team that develops the integration builds that AI security server. Its scope is the schemas for requests and verdicts, the verification of request signatures, and the operational semantics of the service.

*Can one of our Admins handle the settings?*

No. Configuration requires the `organization:manage` permission, which only the **Owner** and **Primary owner** roles hold. The **Admin** role lacks it.

*Does allowing the feature start sending traffic to an unfinished server?*

It does not. Turning on **Allow for your organization**, under **Data and privacy** in **Organization settings**, always forces **Enforce verdicts** off. In that state the server is never contacted and nothing is inspected.

*Are uploaded files part of the standard setup?*

The default covers prompts and tool calls. File checks, which examine uploaded files and their Microsoft Purview sensitivity labels (MIP labels), are in beta and have their own setup step, **Turn on file checks (beta)**. They share a circuit breaker with the other checks, so sustained file check failures can stop checks of every kind.

*How do we pause while engineers fix the server?*

Turn **Enforce verdicts** off. All checks stop within about a minute, requests already in flight finish under the old setting, and the endpoint configuration, custom headers and signing secret are kept. Enforcement stays off until someone turns it back on.